A QA lead named Hana wants Claude to see her screen and operate the test apps she allows. A colleague can already do that, but she has no such option, although her role supposedly grants a broad set of features.

She is looking for computer use, a beta capability that is rolling out to organizations gradually. On Claude Enterprise plans, the Capability access option of a custom role affects who gets it. Roles set to "All capabilities" include computer use. Roles set to "All generally available" don't include it, unless they're left selected when computer use is turned on.

Hana's group has an "All generally available" role that wasn't left selected at that point, while her colleague's role uses "All capabilities." An admin can assign her group a custom role set to "All capabilities" in Organization settings > Roles. Hana's own member role must be "Custom."